`inference_geo: "us"` marks a Claude API request for US-only inference. On Claude 4.6 and later models, each token in such a request draws down 1.1 tokens of Priority Tier capacity, and the rate covers input tokens and output tokens alike. The reason is pricing: US-only inference costs 1.1x on those models. Priority Tier capacity is the committed tokens per minute held by organizations with an existing commitment under the legacy service tiers feature.